Finding an n8n workflow, looking at its details, running it and then checking on the run can all be done from Claude. To locate a workflow there is `search_workflows`, and to inspect one there is `get_workflow_details`. Running a workflow is the job of `execute_workflow`. For the runs themselves, called executions, `search_executions` searches them and `get_execution` retrieves one. All five tools belong to the n8n plugin, listed in the Claude marketplace as "Access and run your n8n workflows".